**Q: My document Q&A service uses citations. I added `output_config.format` to get tidy JSON and now every call returns 400. Is my schema malformed?**

Probably not. Structured outputs, the Claude API feature that holds a response to a JSON schema, are incompatible with citations, and a request that asks for both returns a 400 error. Remove one of the two from the request.

Message prefilling, where you write the start of the assistant's reply yourself, is the other incompatible feature, so drop any prefill as well. Extended thinking, streaming, token counting and the Batches API all work alongside structured outputs, so those parts of your service can stay unchanged.